A genealogy research tool keeps a list of forty archive sites its agent may read. One update is refused, and the developer starts deleting half the entries at a time to find the culprit. The response already names it. When Claude Managed Agents rejects a domain list for `web_search` or `web_fetch` with a 400 `invalid_request_error`, the message gives the list name and the zero-based index of the offending entry. Take this list:

```json
{ "type": "web_fetch", "name": "web_fetch", "enabled": true,
  "allowed_domains": ["203.0.113.7", "archive.example.com"] }
```

The message reads `allowed_domains.0: IP addresses are not supported...`. The part before the dot says the problem is in `allowed_domains`, and `0` points to the first entry, because counting begins at zero; an index of `1` would mean the second. The developer replaces that IP address with the archive's plain hostname and sends the update again.